**I assumed Claude Managed Agents transcripts vanish when a session ends and that ZDR covers them. Is that right?**

That assumption is wrong on both counts for the general case. Claude Managed Agents (beta) is not eligible for ZDR (zero data retention). The one exception is self-hosted Managed Agents under Legacy ZDR. Self-hosted Managed Agents means that you run the entire service yourself, which is a different arrangement from hosting only the sandbox where tools execute.

As for transcripts, a Managed Agents session is a stateful resource. Its transcript stays stored until you delete it, so removing it is a step you have to take yourself.